**Q: If I turn on fast mode in a Slack channel thread, does that come out of my own account? I'd rather not get a surprise.**

The charge goes to your organization. In Claude Tag (Claude in Slack), a channel thread running in fast mode bills to the organization the same way other channel work does. What changes is the price: the thread is charged at the fast mode rates, and fast mode costs more per token than standard speed in exchange for faster output.

Fast mode draws from the organization's usage credits, which get turned on at **Organization settings > Usage** when an Owner allows the feature. Once it is allowed, any member who can message Claude in a channel can start that spending by sending `@Claude !fast` in a thread.